**Tying an npm package to its MCP Registry metadata**

The MCP Registry, currently in preview, verifies that a Model Context Protocol (MCP) server's underlying package matches its metadata. For npm packages, one value has to be identical in two files, for example `io.github.my-username/weather`. In `package.json` that value goes in `mcpName`, which is separate from the npm package's own name:

```json
{
  "name": "@my-username/mcp-weather-server",
  "version": "1.0.1",
  "mcpName": "io.github.my-username/weather"
}
```

The property in `server.json` that must equal `mcpName` is `name`.